Paying for an order, agreeing to a site's terms of service and accepting its cookies all call for affirmative consent. When a desktop automation built on Claude arrives at one of these steps, or at a choice whose real-world effects could be meaningful, a person should be asked to approve it. This human confirmation step is among the safeguards advised for applications that use Claude's computer use tool.